Editors at a crossword publisher should see the clue suggestions that an agent writes, yet the prototype dumps every incoming object onto the screen. The developer wants the words alone. In Claude Managed Agents, the agent's text output arrives in `agent.message` events. Such an event holds an array of content blocks in `$event->content`, so the PHP SDK loop walks that array and prints `$block->text` for each block whose type is `text`. Here `$stream` is the session's event stream, returned by `$client->beta->sessions->events->streamStream()`:

```php
foreach ($stream as $event) {
    match ($event->type) {
        'agent.message' => array_walk(
            $event->content,
            static fn($block) => $block->type === 'text' ? print($block->text) : null,
        ),
        default => null,
    };
}
```

The `$block->type === 'text'` check skips blocks of any other type, and the `default` arm passes over other events. A complete loop also answers paused tool calls and breaks when the session finishes.